Someone asks Claude in a Slack channel to change how much it takes part, and it declines. They follow the Configure link and find that they can't edit `How Claude participates` there either. An assigned channel manager, however, opens the same page and changes the choice without trouble. This pattern in Claude Tag, where only the manager keeps access on the Configure page and requests in Slack are refused whoever sends them, means that `Channel member edits` is set to `Block`.